# Decision guide: is a Slack group DM the right place for Claude Tag?

Claude Tag can work in a Slack channel, a one-to-one DM, or a group DM, which is a direct message among several people. These questions show when the group DM fits.

**Do a few people need to share a task without making a channel?** A group DM serves that purpose, provided Claude has been added to it.

**Does the work need its own instructions or connections?** A group DM is the wrong place for it. It has no Configure page, so nobody can give it instructions or connections of its own.

**Does the task depend on the workspace notes?** In a group DM, Claude keeps notes for that conversation and reads only those notes there. It neither reads the workspace notes nor adds to them.

**Must results appear somewhere else in Slack?** From a group DM, Claude can't post, reply, or react outside it. A routine set up in a group DM delivers its output to that group DM only.

**Will you want to fork a thread?** Forking isn't available from a group DM.

**Whose account should the work run on?** In a group DM, Claude acts with its own service accounts and the organization is billed, not your seat. To run on your own account, use a one-to-one DM with Claude, which does so if you have connected a Claude account.

A small group whose task can stay inside one conversation, with no special setup, is served by a group DM. The limits on settings, memory, routines, posting elsewhere and forking are where it differs from a channel.